**Who do I go to for a key that reads Claude Academy records, and what do I ask for?**

*I figured whoever manages our keys could tick one more box on the existing one.*

Go to your Claude Enterprise organization's primary owner, and ask for a new Enterprise Admin API key, created in claude.ai, with the `read:academy` scope. Ticking a box on the old key won't work, because that scope can't be added to a key that already exists.

Mention which organization you need, since the key reads only the organization that it's created in. Also agree on where it will live before it's handed over. Anyone holding it can read members' email addresses and course records, so store it in a secrets manager.